One helper function handles every Claude reply in a greenhouse controller: it parses whatever arrives. Some replies are JSON climate summaries, and others are requests to open vents. Occasionally the helper chokes.

The controller uses both parts of structured outputs on the Claude API with `claude-opus-5-6`: JSON outputs, where the reply follows a schema, and strict tool use (`strict: true` on a tool), where a tool's input does. Each has its own safe `stop_reason`. JSON output is parsed only on `end_turn`, and a strict tool's input only on `tool_use`. With any other value, the output might not match the schema. In Python, where `response` comes from `client.messages.create`, the JSON path looks like this:

```python
if response.stop_reason == "end_turn":
    texts = [block.text for block in response.content if block.type == "text"]
    summary = json.loads(texts[-1])
else:
    print(f"No usable output: {response.stop_reason}")
```

The vent path needs its own check for `tool_use`.